A contractor works on a machine where Claude Code is pinned to a release older than v2.1.260. He wants a background job removed, can't push its commits right now, and the refusal offers him no way to discard anything.

Before v2.1.260, the `claude rm` refusal for unpushed worktree commits named neither the branch nor the commits, and there was no discard route. He can still delete the background session by removing the worktree with Git first, using the path that the refusal printed:

```bash
git worktree remove --force --force <path>
claude rm <id>
```

The doubled flag is intentional: Git needs `--force` twice for a locked worktree. This sequence keeps the branch and its commits, but it loses any uncommitted changes in the worktree, so he should check for those before starting.